`status.draining.removal_started` is a Boolean on the Anthropic Terraform provider's `anthropic_beta_external_storage`, a bucket in an organization's own cloud account. The API refuses to delete storage that is in use, but on storage in the `draining` status a refused delete can start a removal that cannot be undone. The attribute is true once that has happened, and running another Terraform destroy finishes the removal.